**Is `minimum: 100` still enforced after the SDK strips it?**

That depends on the helper. Claude's copy of the structured outputs schema has been simplified by the SDK, so the field is a plain integer and the bound appears only as `{minimum: 100}` in its description. The check against the bound takes place on your side, once the response is back. It belongs to response validation, the helper's final step, and a helper that doesn't validate responses does not perform it.